Greta is the IT administrator at a mid-sized insurer. Leadership has asked her to bring Claude to the whole company, and her current plan is a spreadsheet of open questions with no clear order.

Claude Academy offers a course whose title addresses this job: "Deploying Claude Enterprise with confidence: The five decisions that shape your rollout". It is filed under "Learn the products" at academy.claude.com/courses. The course has 14 lessons and 1 quiz, its listed duration is 2.5 hr, and it offers a completion badge. Greta can reserve a morning for it before her Claude Enterprise planning meeting and ask the colleagues who share responsibility for the rollout to take the same 14 lessons.